**Wildcard read-deny rules in Claude Code's macOS sandbox**

Wildcard read-deny rules, which are patterns that block reading of matching paths, changed in three ways on macOS in the Claude Code 2.1.236 sandbox. They take precedence inside allowed read regions, they cover the contents of the directories they match, and renaming the denied file can't bypass them. The changelog's example of such a rule is:

```
**/.env
```